A bakery chain's developer reads through the IAM roles granted to Anthropic on the company's Amazon S3 bucket. Her colleagues want to know whether the replies they wrote could be erased for good by one of those roles.

The bucket is customer-owned storage for Enterprise Frontier Safeguards (EFS), in beta on Claude Platform, where permanent deletion depends on the role:

- The transcripts and review roles can permanently delete Transcripts, Safety Cases, summaries, and Safety Notices.
- Those same roles can't permanently delete the team's responses.
- The media-erasure role can permanently delete object versions under `media/`.

So her colleagues' responses are out of reach of the transcripts and review roles. The prefix `slab/` works differently: the bucket policy's `NobodyHardDeletesSlabVersions` statement denies `s3:DeleteObjectVersion` there to everyone, and no other prefix has such a statement.